In a sales-call coaching app, older code tags the final message block with its own `cache_control` and a one-hour lifetime. A teammate later added a request-wide `"cache_control": {"type": "ephemeral"}`, and Claude's Messages API began answering with 400 errors.

Two prompt caching settings are aimed at one block. The top-level field enables automatic caching, which targets the last cacheable block and defaults to a 5-minute TTL (cache lifetime). When the last block already carries an explicit `cache_control`, the result depends on whether the TTLs agree. With the same TTL, automatic caching is a no-op. With a different TTL, the API returns a 400 error.

To fix it, the team can delete the marker on the last block, or make the top-level TTL match the block's:

```json
{ "cache_control": { "type": "ephemeral", "ttl": "1h" } }
```